A developer who wants to see a memory store's versions on Amazon Bedrock from the shell sets five variables: `AWS_REGION`, `MEMORY_STORE_ID`, `AWS_ACCESS_KEY_ID`, `AWS_SECRET_ACCESS_KEY` and `AWS_SESSION_TOKEN`. One curl command then uses all five:

```bash
curl https://bedrock.$AWS_REGION.amazonaws.com/anthropic/v1/memory_stores/$MEMORY_STORE_ID/memory_versions \
    -H 'anthropic-version: 2026-10-21' \
    -H 'anthropic-beta: managed-agents-2026-04-01' \
    --aws-sigv4 "aws:amz:$AWS_REGION:bedrock" \
    --user "$AWS_ACCESS_KEY_ID:$AWS_SECRET_ACCESS_KEY" \
    -H "x-amz-security-token: $AWS_SESSION_TOKEN"
```

The region appears twice, once in the host name and once in the signing string. The Claude API operation that this command invokes is the beta List Memory Versions endpoint.